A developer at a property management firm has built an assistant on Claude through Google Cloud's Vertex AI. Each tenant question goes out with the same long block of building rules and instructions, and both the bill and the response time reflect that repeated work.

Prompt caching addresses this. It is an optimization feature that makes requests to Claude cheaper and faster when the same content is sent again and again. The developer marks the building rules for caching. On the first request, Claude processes that content and writes the result to the cache. Follow-up requests containing exactly the same content read from the cache and skip the processing step.

Two limits apply: the content must be identical, since a one-character edit invalidates the entry, and the Claude Academy course on Vertex AI gives the cache a lifetime of 5 minutes.